**What a Claude Code session posts back to Slack**

A Claude Code session started from Slack reports back to the conversation. As the session progresses, Claude posts status updates to the Slack thread. Once it is complete, the user finds a link to the full session, where changes can be reviewed, along with a direct link to open a pull request. Anthropic described this flow in its December 8, 2025 announcement of the research preview.